A help desk technician is asked which of a developer's two laptops fetched the company's Claude Code settings last Tuesday, and whether records from ten months ago still exist. The company has usage analytics on in its Claude Desktop third-party (Desktop 3P) deployment.

The first question can't be answered from the record, because a Claude Code settings download record doesn't identify the computer. It holds the member's Claude account ID, the organization's ID and inference provider, the time, the Claude Code version, and fixed labels such as the product name and plan type. For the second question, Anthropic keeps each record for 365 days, so a ten-month-old one is within that window unless an administrator has deleted stored usage data.